Passing `instructions` to compaction, the Claude API's server-side summarize-and-continue edit, replaces the default summarization prompt. The string is not appended to the default. Whatever task-critical state the default prompt would have kept must therefore be requested explicitly in the custom text. A support agent's string, for example, should name the open ticket details and pending steps that the agent needs in order to carry on.